The configuration server at a media company hands out a Bedrock proxy address, yet the desktop app acts as though it never received one. The endpoint engineer notices that the configuration server sits at `https://config.example.com` and the proxy at `https://proxy.example.net`.

In Claude Desktop on 3P, the key `inferenceBedrockBaseUrl` (**Bedrock base URL**, since version 1.2581.0) is origin-pinned. A URL delivered by a bootstrap server, the server that returns configuration to the app, must share the origin of `bootstrapUrl`. Otherwise Claude Desktop drops it.

The engineer has three routes. She can serve the proxy from the same origin as `bootstrapUrl`. She can set `bootstrapOidc`, which lifts the limit. Or she can put the value in an MDM profile, the local configuration file or the Enterprise Admin Console, where the limit does not apply. A bootstrap-delivered value may also need the user's approval.